One AWS account can't mix eligible and ineligible customers once it has zero data retention (ZDR) on Amazon Bedrock, since opting in extends ZDR to every request the account sends to models in AWS's program. The answer is account separation. Eligible end customers go in the account you opt in, while ineligible ones and your internal Claude usage run in another account that you leave out. Avoid choosing an account that already serves end customers with Enterprise Frontier Safeguards. Also expect that AWS's program might include fewer models than your terms do.